**Continuing a conversation and collecting structured results from the Claude Code Base Action**

Picking up a Claude Code conversation after a workflow step has ended requires the session's ID together with the `--resume` flag; the Claude Code Base Action exposes that ID as its `session_id` output. Getting structured fields back works differently: the step includes `--json-schema` among the CLI arguments in its `claude_args` input, and the resulting fields come back as a JSON string in the output named `structured_output`.